**A migration agent that only touches one module**

Asked to port a whole service over several hours, an agent on Claude Sonnet 5.6 handles a single module and reports back; on another run it turns the job down. Both outcomes can share a cause. A model that sees a token countdown plainly too small for the request, for example 20,000 tokens against multihour coding work, may narrow the scope, halt with partial results or decline. Before adjusting anything else, raise the `total` of `task_budget`, the advisory allowance from the Claude Messages API beta `task-budgets-2026-03-13`.